# Worked Example: Viewing Pages 2 to 5 of a Word Document

**The task.** A user hands Claude a Word file named `document.docx` and wants the layout of pages 2 through 5 checked by eye. Claude is working with the example DOCX skill printed in Anthropic's November 19, 2025 article "How to create Skills: Key steps, limitations, and examples". A skill is a file of custom instructions for a specific kind of task, and this one prescribes a two-step route for visual analysis: Word to PDF, then PDF to images.

**First, produce a PDF.**

```bash
soffice --headless --convert-to pdf document.docx
```

**Next, consider the general image command.** The skill's basic form carries no page limits:

```bash
pdftoppm -jpeg -r 150 document.pdf page
```

It creates files such as `page-1.jpg` and `page-2.jpg`. This task concerns four pages only, so the command needs a range.

**Then, add the range.** In `pdftoppm`, `-f N` names the first page to convert and `-l N` names the last. Starting at page 2 and stopping at page 5 gives:

```bash
pdftoppm -jpeg -r 150 -f 2 -l 5 document.pdf page
```

This converts only pages 2-5.

**Reading the finished command from left to right:**

- `-jpeg` asks for JPEG output. Writing `-png` in its place would produce PNG files.
- `-r 150` renders at a resolution of 150 DPI, a value the skill says to adjust for the balance of quality and size.
- `-f 2` starts from page 2.
- `-l 5` stops at page 5.
- `document.pdf` is the PDF made in the first step.
- `page` is the prefix for the output files.